**Q: I'd assumed that sending events to a Managed Agents session on Amazon Bedrock never blocks on the sandbox and always succeeds whether or not it comes up. Is that true for every session?**

It isn't. The behavior depends on the session's use of S3. In the beta Managed Agents API on Amazon Bedrock, a session with no S3 resource and no S3 skills folder behaves differently: the Send Events request (`POST /anthropic/v1/sessions/{session_id}/events`) can wait for the sandbox, and it can fail if the sandbox does not start.

What you describe matches a session that has an `s3_mount` or `s3_object` resource, where the request does not wait and still succeeds without a sandbox. For sessions with neither an S3 resource nor an S3 skills folder, be ready for a wait and a failed request.